**Auditing request code for leftover thinking budgets**

Code that still sends `budget_tokens` to the Claude Messages API falls into two groups on current models. Calls to Claude Opus 4.7 or later, Claude Sonnet 5 or later, and Claude Fable or Mythos 5/5.1/5.2 fail with a 400, as the parameter no longer exists there. Calls to Claude Opus 4.6 and Claude Sonnet 4.6 rely on a deprecated parameter. Both groups have the same fix, which is switching to adaptive thinking:

```json
"thinking": {"type": "adaptive"}
```